# How to verify a Google Drive, Calendar, or Gmail connector in Claude Tag

After an admin adds a Google connector to Claude Tag, two short requests show whether it is live and whether it works. A connector here is the shared link that lets Claude read documents, spreadsheets, calendar events, and email from Google with its own credential, not a person's. The steps are the same whether the admin used Google sign-in or a GCP service-account key.

**Before you start.** With Google sign-in, the connector reaches whatever the signed-in Google account can see. Share the relevant folders and calendars with that account in Google before testing.

**1. Choose the right place.** Open a channel where the connector is on, and start a new thread there.

**2. Ask what Claude can reach.** Send this message:

```text
@Claude what can you access from this channel?
```

**3. Read the list.** Claude replies with what it can access from that channel. Once the connector is live, Google Drive, Google Calendar, or Gmail is on that list.

**4. Run a real read.** Stay in the same thread and ask Claude to read something from the service. For Google Calendar, today's events make a good test. For Google Drive, name a specific document:

```text
@Claude read today's calendar events
```

The first request shows that the connector is live in the channel, and the second confirms that it works by pulling content from Google.

Keep in mind that the connector is shared. Anyone in a channel where it is on can ask Claude to read whatever the connected account can see in Drive, Calendar, and Gmail, which is why a dedicated Google account is recommended over an admin's own.